An employee who wants to know a coverage limit, whether an expense is eligible, or how a life event changes their benefits can get an immediate answer at any hour from the benefit assistant that the insurance platform Newfront built with Claude. No HR email or business-hours wait is involved. According to Newfront co-founder and CTO Gordon Wintrob, the assistant deals with sensitive inquiries privately and accurately; his examples were prescription sunglasses coverage and help during a divorce.